# Porting reference: tool error handling across Claude API SDKs

The tool runner is a beta SDK helper that runs Claude's tool calls and sends back the results. Code that watches for failing tools doesn't translate line by line between languages. These are the equivalents for four of them.

**Python.** Within `for message in runner:`, check for `message.stop_reason == "tool_use"` and then call `runner.generate_tool_call_response()`. The return value is a dict, `{"role": "user", "content": [...]}`, and `block.get("is_error")` identifies failed blocks before Claude receives them. Raise to halt, or log and carry on.

**TypeScript.** Within `for await (const message of runner)`, use `await runner.generateToolResponse()` when `message.stop_reason === "tool_use"`. Skip an absent result or string `content`. Otherwise a failure is any block where `block.type === "tool_result" && block.is_error`. Throw to halt, or log and carry on.

**C#.** No hook lets you view a tool result ahead of sending. The control point is the tool body: throw `BetaToolError`, and the runner builds a `tool_result` with `is_error: true` from the content you provide.

```csharp
throw new BetaToolError($"Weather service unavailable: {ex.Message}");
```

Here `ex` is an exception caught inside the tool.

**Rust.** The SDK has no tool runner. Use the manual loop, in which your code handles tool calls and results itself.

Log settings differ too. The `ANTHROPIC_LOG` environment variable switches on SDK logging, including request and response detail, with `info` or the more verbose `debug`.

| Reads `ANTHROPIC_LOG` | Doesn't read it |
|---|---|
| Python, TypeScript, Java | Go, Ruby, C#, PHP |